**`page` carries the previous response's `next_page`**

`page` is an optional parameter of the Admin API's `GET /v1/organizations/academy/enrollments`, which lists Claude Academy course enrollments. Its value is the `next_page` returned by the previous response. Every follow-up request repeats the filters and order of the first. A `next_page` of `null` marks the last page. Below, `{next_page}` stands for the value copied from the first response:

```
GET /v1/organizations/academy/enrollments?order=asc
GET /v1/organizations/academy/enrollments?order=asc&page={next_page}
```